A repository administrator at a university lab gets two complaints in one afternoon. One student's pull request lists the risk rating with no result. Another's doesn't mention the rating at all.

Both concern a classifier in Claude Approvals (public beta, Team and Enterprise plans). A classifier answers a question about a pull request, and its line appears in Claude's comment or in the Claude Approvals check's summary. The two symptoms have different fixes.

For the line with no result, she waits until the run's time limit is up. A run can take up to 10 minutes, or longer if `def.yml` allows more. Then she has someone approve the pull request or request changes.

For the missing line, she opens `.claude/approvals.yml` and checks the rule that names the classifier. It needs a `verdict`, and its `paths` have to match the file that was changed.